The follow-up request in Claude's client tool round trip resends the whole exchange. In Python, `messages` keeps the user's original question, then gains Claude's earlier reply as an assistant message and a user message holding the `tool_result`. The same `tools` and `tool_choice` are passed again, and the answer is the `text` block:

```python
messages += [
    {"role": "assistant", "content": response.content},
    {
        "role": "user",
        "content": [
            {"type": "tool_result", "tool_use_id": tool_use.id, "content": weather}
        ],
    },
]
followup = client.messages.create(
    model="claude-opus-5-6",
    max_tokens=1024,
    tools=tools,
    tool_choice={"type": "auto", "disable_parallel_tool_use": True},
    messages=messages,
)
print(next(block for block in followup.content if block.type == "text").text)
```